# Decision guide: time zone sharing and incognito chats in Claude Desktop on 3P

Two boolean managed-configuration keys, both available since version 20.10192.0 of Claude Desktop on 3P, have opposite defaults. `locationMetadataEnabled` is on unless set to `false`, and `incognitoChatsEnabled` is off unless set to `true`.

## Should Claude know the user's time zone?

"Location metadata" means coarse data, specifically the time zone. Claude receives no city or region under either setting.

- **Leave `locationMetadataEnabled` on** to let each user decide. Anyone can turn it off for themselves in **Settings → Privacy**.
- **Set it to `false`** to decide for everyone, since users then cannot turn it on. Claude isn't told the time zone, and the commands it runs in a chat go by UTC. A task or Code session on the user's computer is different and still follows that computer's clock.

## Should users have incognito chats?

An incognito chat stays out of the user's history, memory, and search.

- **Set `incognitoChatsEnabled` to `true`** if the organization accepts having no trace of these chats. Its telemetry collector gets nothing of them, and a chat on the user's computer leaves the organization no record. The model provider still gets whatever any chat sends.
- **Leave it off** if users should not start such chats.

Incognito chats on the user's computer are short-lived. One is deleted when Claude quits or restarts, or, after a crash, when that user starts Claude again. It is also deleted after 30 unused days, or after `chatSessionRetentionDays` if that key is set. Reversing the decision later preserves nothing: turning the key off stops new incognito chats, and the existing ones are still deleted.